**`command`, `envHelper`, and `args` on a cross-platform local server**

On a local (`stdio`) entry in `managedMcpServers` that serves several operating systems, Claude Desktop on 3P expects the Windows values of `command`, `envHelper`, and `args` in the entry itself. The values for other systems go under `platformOverrides`, where `darwin` means macOS. Install each file that those three keys name, and any script that `envHelperArgs` names, in a folder that only administrators can change.

```json
"command": "C:\\Program Files\\Corp\\corp-server.exe",
"platformOverrides": {
  "darwin": { "command": "/opt/corp/bin/corp-server" },
  "linux": { "command": "/opt/corp/bin/corp-server" }
}
```